**Code Review: A Shell Script That Calls the `ant` CLI**

The change under review creates an agent, a beta resource of the Claude API, with the `ant` CLI. The author wants to capture the new ID and keep logs free of color.

```bash
export FORCE_COLOR=1
AGENT=$(cat body.yaml | ant beta:agents create \
  --api-key-stdin \
  --format pretty \
  --no-color \
  --transform id)
```

**1. Standard input is claimed twice.** `--api-key-stdin` consumes everything on standard input and treats it as the API key, so the piped YAML can't also serve as the request body. Pipe the key and move the body into flags. The same rule holds for `--auth-token-stdin`, which reads a bearer token.

**2. `pretty` is for people.** It frames the response in a box and doesn't produce JSON. Remove it.

**3. The ID should be unquoted.** Add `--raw-output`, or `-r`, which drops the quotes around a string result in the manner of `jq -r`.

**4. `--no-color` can't win here.** The `--color` and `--no-color` flags override `NO_COLOR`, but neither overrides `FORCE_COLOR`. Delete the export. By default, `ant` colors standard output only when it goes to a terminal.

**5. Be careful about retrying on exit code 1.** If the GJSON path given to `--transform` finds nothing in the response body, the command exits with 1, prints the error and body to stderr and prints nothing to stdout. The agent has been created all the same.

Revised version:

```bash
AGENT_ID=$(printf '%s' "$KEY" | ant beta:agents create \
  --api-key-stdin \
  --name "My Agent" \
  --model '{id: claude-opus-5-6}' \
  --transform id --raw-output)
```